**I uninstalled a Claude Code plugin, but the extra plugins that came with it are still listed. Shouldn't uninstall have cleaned those up?**

Uninstalling doesn't remove them. When you install a marketplace plugin that declares dependencies, meaning other plugins it relies on, Claude Code installs those dependencies automatically. Removing the main plugin later leaves the auto-installed dependencies in place.

They stay until you run the prune command in your shell:

```bash
claude plugin prune
```

Note that this is a terminal command, not something you type at the Claude Code session prompt. Cleaning up fully therefore takes two steps: uninstall the plugin, then run `claude plugin prune` to clear the auto-installed dependencies it left behind.